**Adding evidence to an open investigation: the `investigation-add` skill**

The Employment Counsel plugin, named employment-legal, is part of Anthropic's GitHub repository anthropics/claude-for-legal and covers in-house employment law workflows. One of its skills, `/employment-legal:investigation-add`, takes new material and adds it to the log of an investigation that is already open. The material can be documents, interview notes or observations.

The skill's own description says when to use it: when new evidence, interview notes or document productions come in for an open investigation. It serves a matter that exists and is still gathering material.

Three things happen to the incoming data. Document batches are processed against the documented pull criteria. Items that are significant are surfaced, meaning they are brought forward for the user's attention. Everything that was reviewed is logged, and the stated purpose of that complete log is coverage verification, so the record shows what was looked at and not only what was surfaced.

The `investigation-add` file is short because the detailed method is kept elsewhere in the plugin. A reference skill called `internal-investigation` holds the needle-finding process, the format for log entries, the surface-ratio rules and the tracking of the sources checklist. The `investigation-add` skill directs Claude to load `internal-investigation` before doing substantive work.

The plugin's README states that every output is a draft for attorney review and not a legal conclusion: a lawyer reviews, verifies and decides.